**`background: true` and `run_in_background: true` in teammates**

`background: true` in a subagent definition causes Claude Code to return an error when an in-process teammate spawns that subagent. A teammate's `run_in_background: true` request also fails, either with an error or by running silently in the foreground. The reason is that a teammate's background work can't outlive the lead's process, so an in-process teammate's own subagents run in the foreground. Subagents launched from the main conversation follow the background default. This is a current limitation of agent teams, the experimental feature where a lead session coordinates teammate instances.